**Does the Sprinto plugin give Claude anything for setting up checks or monitors?**

It does. The tools shown for the Sprinto plugin in the Claude marketplace include `action__ADD_CUSTOM_CHECK`, `action__ADD_PROGRAMMABLE_MONITOR` and `action__ADD_MONITOR_EXCEPTION`. Reading the names, they add a custom check, a programmable monitor and an exception to a monitor. The plugin as a whole is described as helping authorized organization users inspect compliance status and manage audits, controls, risks, evidence and more. One caveat from the listing applies to these tools as to the rest: Anthropic cannot verify that a developer's tools will work as intended or that they won't change.